Fulfil, an ERP (enterprise resource planning system) with a connector in the Claude marketplace, runs a brand's operations in one system, according to its listing. That system handles orders from Shopify, marketplaces, wholesale and retail, along with inventory across warehouses, fulfillment, EDI (electronic data interchange), purchasing and accounting. The listing says the result is that the operational record and the financial record are the same record.